**Anatomy of `final_summary_prompt` in Python meta-summarization**

`final_summary_prompt` is the user message for the last Claude API call in a Python meta-summarization example, which summarizes chunks and then combines them. It wraps the joined `chunk_summaries` in `<chunked_summaries>` tags and lists the details to extract (`details_to_extract_str`). It requests bullet points nested within an XML header for each part of the summary, such as `<parties involved>`. Information that isn't explicitly stated is to be noted as "Not specified", and no preamble is wanted. The accompanying system prompt is "You are a legal expert that summarizes notes on one document."

```python
final_summary_prompt = f"""

You are looking at the chunked summaries of multiple documents that are all related.
Combine the following summaries of the document from different truthful sources into a coherent overall summary:

<chunked_summaries>
{"".join(chunk_summaries)}
</chunked_summaries>

Focus on these key aspects:
{details_to_extract_str}

Provide the summary in bullet points nested within the XML header for each section. For example:

<parties involved>
- Sublessor: [Name]
// Add more details as needed
</parties involved>

If any information is not explicitly stated in the document, note it as "Not specified". Do not preamble.
"""
```